**The "Worker Classification Analysis" template in claude-for-legal**

"Worker Classification Analysis" is the output template of the worker-classification skill in Anthropic's claude-for-legal repository. It sits under a work-product header that differs by user role and begins with four fields:

```markdown
## Worker Classification Analysis
**Proposed arrangement:** [what they described]
**Jurisdiction:** [state/country]
**Purpose(s):** [federal tax / state wage-hour / UI / WC / benefits]
**Tests applied:** [list, each with pinpoint cite and currency date]
```

Six parts follow in order: Bottom line, Classification, Test results, Gap analysis, Escalation and Next steps. Bottom line says whether to proceed, fix something first, or stop, with a one-sentence reason.